**Choosing a sharing endpoint in the Zoom Docs API**

Six operations in the Zoom Docs API deal with collaborators on a file or with the file's general access setting. The right one depends on what is being read or changed.

*To see who collaborates on a file,* send GET to `/docs/files/{fileId}/collaborators`. The operation ID is `ListCollaborators`.

*To add collaborators,* keep that path and switch the method to POST. This is `AddCollaborators`.

*To act on one existing collaborator,* use the longer path `/docs/files/{fileId}/collaborators/{collaboratorId}`, then pick the method by the goal. PATCH changes the collaborator's role on the file (`ModifyCollaboratorRole`). DELETE takes the collaborator off the file (`RemoveACollaborator`).

*To work with the file's general access setting,* leave the collaborator paths and go to `/docs/files/{fileId}/general_access_setting`. GET reads the setting (`GetFileGeneralAccess`), and PATCH modifies it (`ModifyFileGeneralAccess`).

Two of these choices use PATCH, and the path tells them apart. A role change needs both a `{fileId}` and a `{collaboratorId}`, while a change to the general access setting needs only the `{fileId}`.

Picking the endpoint does not settle the scopes. In the Zoom Docs API, scope names are defined per operation and are frequently granular. The Zoom Docs reference in the Zoom plugin, part of Anthropic's knowledge-work-plugins repository, therefore says to check the Zoom API Hub operation page for the exact scopes before implementation. An integration that uses several of these six operations has an operation page to check for each.